`scope` replaces `workspace_id` when Anthropic's Admin API lists, retrieves or updates API keys on API version `2026-10-21`. For a key that belongs to a workspace, `scope.workspace_id` holds the workspace's real ID, and this includes the Default Workspace. The `workspace_id` filter on the API key list is unchanged. An all-workspaces key has no `workspace_id`, and its scope looks like this:

```json
{"scope": {"type": "organization"}}
```